Resources, a tab of the Inspector side panel in the Claude Console's session viewer, shows what is mounted in a Claude Managed Agents (beta) session: files, repositories, and memory stores, each at its container path. For a memory store it includes the memories inside and the changes this session made to them. Two more lists appear on the tab: the files the agent wrote to `/mnt/session/outputs`, and the skills attached to the session's agents.